**Fable grayed out or missing in Claude Code**

A grayed-out Fable row with an explanatory note means your organization can't use Fable at all; zero data retention is one example of such a situation. A Fable row that doesn't appear points to an exclusion by `availableModels` or by organization model restrictions. Apart from those cases, Claude Code users on the Anthropic API will find a Fable model when they open the `/model` picker.